Claude Cowork supports two common research tasks. In research synthesis, Claude combines information from web searches, articles, papers, and notes into a coherent report or summary. In transcript analysis, Claude extracts themes, key points, and action items from meeting notes, interviews, or lecture recordings. Cowork is the agentic feature of Claude that carries out multi-step tasks on your behalf, and it comes with the paid plans: Pro, Max, Ultra, Team, and Enterprise.